To choose the right error for a missing capability in the Model Context Protocol (MCP), version 2026-07-28, ask which party lacks it. If handling the request needs something the client left undeclared, the server responds with code -32021, named `MissingRequiredClientCapabilityError`. If instead the called method sits behind a capability that the server itself never advertised, the server responds with code -32601, named `MethodNotFoundError`.